**Q: I use Claude Code Remote Control from Chrome with Trusted Devices turned on, but that browser isn't in my Trusted devices list and I never got the security email. How do I cut off its access?**

Log it out from the **Where you're logged in** list in your account settings at claude.ai/settings/account.

The likely cause is a device-bound sign-in. Browsers such as Chrome can tie a claude.ai sign-in to a key on the computer using Device Bound Session Credentials (DBSC). If claude.ai accepts that key, the browser can enroll for Trusted Devices in the background for that sign-in. A browser enrolled this way might not appear in your **Trusted devices** list and might not trigger an enrollment email, so logging it out is how you end its access.